Port 22 has to be open to a Git host when a plugin marketplace or a plugin has an address beginning with `git@`, because Claude Code fetches from such an address over SSH. When the address begins with `https://`, the connection uses HTTPS instead. The form of the address decides the port in this way for automatic plugin updates in Claude Desktop on third-party (3P).